Before quoting a project, a freelancer asks a regional moving company what she needs to script which add-ons Claude uses in the crews' Slack channels. The first question is the company's plan, because the Claude Tag API serves Claude Enterprise organizations only. It is a beta, and its beta header is `experimental-claude-tag-2026-10-21`.

If the company qualifies, managing the plugins of a Bundle, the object that gives Claude tools in Slack channels and workspaces, calls for three things:

- The general Claude Tag API prerequisites.
- An Enterprise Admin API key, placed in the `ANTHROPIC_API_KEY` environment variable.
- The ID of the Bundle to manage, which starts with `capp_` and comes from finding the Bundle first.

The key also needs scopes: `read:claude_tag` for reading a Bundle's plugins, `write:claude_tag` for changing them, and `read:plugins` for finding the organization's plugin IDs.